An airline's baggage-claims portal summarizes passenger reports with the Claude API. The site reliability lead sees latency climbing but only has a hand-rolled timer around the call, and she would rather send proper data to an observability vendor.

OpenTelemetry traces track latency and token spend by recording each step of a request as a span. Partner platforms that can take Claude's traces include New Relic, an intelligent observability platform; Dynatrace, observability built for the age of AI; and Honeycomb, an observability platform for the new shape of software.

To see each model run within a request, she uses API tracing: an Admin adds a destination in the Claude Console or with the Admin API. It supports the Claude API, Claude Platform on AWS and Claude Models on Google Cloud (Anthropic managed). The default Metadata only mode already includes timing and token counts.